The eligibility mark on a user profile is how a company tells Anthropic that a customer is eligible for Enterprise Frontier Safeguards (EFS), in beta for customer traffic. A user profile is an API record that separates one customer's requests from others. On paths where customers must be eligible, the company first checks the customer on its own systems and then marks the profile. Anthropic approves or declines it afterward. A company that Anthropic has told its customers apply directly does neither the check nor the marking.